Counsel for a family-owned distributor that is being sold faces two tasks in the final weeks: listing the important contracts that the deal document requires the seller to disclose, and telling the owners what still stands between them and closing.

Two commands in the M&A module of Anthropic's Corporate Counsel Plugin (claude-for-legal repository) cover these tasks:

```
/corporate-legal:material-contract-schedule
/corporate-legal:closing-checklist
```

The first builds a material contracts disclosure schedule from diligence findings, following the purchase agreement's definition. The second produces a closing checklist that shows what is blocking closing and what the critical path is. The checklist is self-updating: it ingests from diligence and from schedule builds, so work done on the schedule flows into it. Both outputs are drafts that a lawyer reviews before relying on them.